**Briefing for the Reviewing Attorney: Reading privilege-log-review Output**

**Subject.** The privilege-log-review skill in the litigation-legal plugin of Anthropic's claude-for-legal GitHub repository.

**Where your time goes.** The skill divides a privilege log into obviously privileged entries, obviously non-privileged entries, and entries that need thought. Its purpose is to sort the first two groups so that your time is spent entirely on the third.

**Which law was applied.** The review uses the rules of the forum specified in the config. The skill cautions that privilege scope (attorney-client and work product), waiver doctrine and log-form requirements vary materially across federal circuits and state courts. Re-run the review against the controlling forum if the matter involves a different forum, a transferred case, multi-jurisdictional production or a choice-of-law question on privilege, since the calls may not transfer.

**What a pinpoint cite should cover.** A pinpoint is a citation to a specific passage. When one rule or case is cited for a multi-part proposition, the skill requires the pinpoint to cover every element; otherwise the cite is split or the proposition is narrowed. Its stated concern is that a cite backing only part of a privilege position gets the position rejected when opposing counsel reads it and shows that it misses the contested element.

**How citations were checked.** The skill prescribes two passes. The first extracts every rule, case, statute, local order and record cite and reports "Found [N] citations." The second checks each one, with no sampling and no stopping at the first five.

**What the coverage line tells you.** It gives the number checked out of the total, the number that could not be retrieved and need manual verification, the number confirmed, the number flagged as potential miscitations, and the number flagged as misgrounded, meaning the cite exists but doesn't support the proposition.